Where do 28,600 MTok of input and 1,500 MTok of output (MTok meaning a million tokens) come from? A billion monthly posts of 100 characters total 100B characters, or 28.6B tokens at 3.5 characters per token. Flagging 3% of those posts at 50 output tokens apiece yields 1.5B tokens. Both volumes rest on the content moderation guide's batch processing prompt and might not match real costs. They are the inputs to Anthropic's cost estimate for moderating a social media platform with Claude.